**I'm pretty new to all this, and someone told me that apps deployed with the `tiny` part of the Tiniest Cloud plugin can use a language model without me pasting in any keys. Did I understand that correctly?**

Yes, that matches how the component is described. In the Tiniest Cloud plugin for Claude, `tiny` is the component for building apps, websites, dashboards and reports and deploying them to Tiniest Cloud. Its description says that Tiniest Cloud gives each deployed project an LLM (a large language model), along with sign-in, per-user storage and backend functions, "with no keys or configuration." The claim comes from the plugin's own listing in the Claude marketplace on claude.com.